An architect's studio wants a shared pointer in its video review tool, so that everyone sees where the presenter's mouse is on a floor plan. The developer asks how often she can send positions, how large each update may be, and whether every one will arrive. For the Zoom Video SDK command channel, which carries custom data between participants, the Windows example in the Zoom plugin (Anthropic's knowledge-work-plugins repository) gives three limits. The maximum message rate is 60 messages per second. The recommended maximum message size is about 1KB. Reliability is best effort, meaning delivery is not guaranteed. She should therefore keep each update small, send no more than 60 per second, and not assume every position lands. The example's `RateLimitedSender` class spaces out sends with this constant:

```cpp
static const int MIN_INTERVAL_MS = 17;  // ~60/sec
```